Claude Managed Agents lets companies bring their own sandbox setup and choose where and how it runs. A sandbox is the isolated environment where an agent's work happens. The product can operate in a sandbox the customer controls, either on the customer's own infrastructure or with a managed provider. Anthropic said on September 28, 2026 that Managed Agents was available as of that day.